# Troubleshooting: garbled text after a Resumable Messages stream resumes

These symptoms affect clients that parse raw stream events with the Resumable Messages beta (`resumption-2026-10-08`) on Claude Platform, where a paused turn continues in a second request.

**The screen shows "An indAn index speeds up".** The resuming stream sends the interrupted block again from its start. Deltas that the paused response already returned arrive with `"replayed": true` on `content_block_delta`, and new output has `"replayed": false`. Skip a replayed delta in the display when that output was already shown.

**The stored block reads "ex speeds up", with the start missing.** The display filter was also applied to storage. Build blocks from every delta, replayed ones included.

**Resumed text is appended to the wrong block.** Numbering restarts: each response begins at `index` 0, so a block interrupted at `index` 1 can return at `index` 0. Keep a separate set of blocks for each response.

**The fragment "An ind" is stored as its own block.** The client ignored `"incomplete": true` on `content_block_stop`. Leave that block out of `content`. Waiting for `incomplete_content` doesn't help, because a stream doesn't fill it. The SDK's streaming helpers populate it by moving the incomplete block out of `content`.

**No token was captured.** The token arrives in `message_delta`, between `content_block_stop` and the final `message_stop`:

```sse
event: message_delta
data: {"type": "message_delta", "delta": {"stop_reason": "max_tokens", "stop_sequence": null, "stop_details": {"type": "max_tokens", "resumption": {"type": "available", "token": "Er0BCkYIBxgC..."}}}, "usage": {"output_tokens": 32768}}
```

Read it from `delta.stop_details.resumption.token` after confirming that the type is `available`.